**My understanding is that AWS tooling picks everything up from `AWS_REGION`. I exported it, yet `ant` still isn't using Claude Platform on AWS. Bug?**

No, that's the expected behavior. In Anthropic's `ant` CLI (1.42.0 or later for this platform, newer for `ant apply`), `AWS_REGION` by itself doesn't select Claude Platform on AWS. Any of three things does: a workspace ID (`ANTHROPIC_AWS_WORKSPACE_ID` or `--aws-workspace-id`), the `--aws-region` flag, or an API key generated in the AWS Console. Note the asymmetry: the region flag selects AWS, while the region variable doesn't.

The standard setup supplies both a region and a workspace:

```sh
export AWS_REGION="<region>"
export ANTHROPIC_AWS_WORKSPACE_ID="<workspace-id>"
ant auth status
```

With flags, pass `--aws-region` together with `--aws-workspace-id`. Confirm in the status output that AWS is the active credential, since other credentials such as `ANTHROPIC_API_KEY` outrank it.